Japanese was the listed presentation language for several sessions on Anthropic's Tokyo schedule for 11 June 2026, with such sessions appearing on both the Founder stage and the Builder stage. Those two stages, together with a track of Workshops, made up the three parts of the day's program. The event arranged in this way was Code with Claude: Extended Tokyo.